**Pairing a silence tally with a request to report**

Keep a tally of the steps where an agent called tools without writing a note, then send a turn-scoped system message that asks Claude to give an update. Those two pieces together handle an agent, for instance a database-cleanup agent on Claude Fable 5, whose progress updates have dried up. Progress updates are the brief between-call notes available in beta on the Claude API. The example that puts the tally and the message together is titled "Reminding a quiet agent to send progress updates".